Car-parts buyers ask a Claude-powered compatibility checker whether a part fits, and it sometimes searches the web first. The developer's own logging captures little beyond output size and says nothing about reused prompt content or those searches.

For a Claude Console organization with an existing integration, the Usage API covers this. It is the `/v1/organizations/usage_report/messages` endpoint of the legacy Usage and Cost API, and it tracks token consumption for the whole organization, with breakdowns by model, workspace, and service tier. Four token kinds are measured: uncached input, cached input, cache creation, and output. Usage of server-side tools such as web search is tracked as well. The endpoint belongs to the Admin API, so keys scoped to a single workspace don't work. Claude Enterprise organizations can't call it, and new integrations should use the beta Usage and Cost Analytics API.